Control over colors, borders, rounded corners and spacing is what makes theorem and example boxes look professionally typeset in LaTeX course materials. An instructor who wants that publisher-quality finish, rather than standard LaTeX rectangles, should specify the visual element outright when prompting Claude. The instruction to give is to build the colored boxes with the tcolorbox package.